Two different questions about consumption in Claude Code have two different commands. For how much the current session has used and spent, run `/cost`. For the usage limits on your plan and where you stand against rate limits, run `/usage`. Both API billing and usage limits are measured in the same unit of text, about ¾ of a word in size, which is called a token.